`eager_input_streaming`, when `true`, opts one user-defined tool into fine-grained tool streaming, the Claude API mode that sends tool input unbuffered and unvalidated. The field is set tool by tool, so add it to every definition that needs it. The request itself must also have streaming enabled. A tool definition in Python looks like this:

```python
tool = {
    "name": "make_file",
    "description": "Write text to a file",
    "eager_input_streaming": True,
    "input_schema": {
        "type": "object",
        "properties": {"filename": {"type": "string"}},
        "required": ["filename"],
    },
}
```